After a help desk chatbot is pointed at Claude Sonnet 5.5, its requests start failing with a 400 error. The code has always sent a setting to switch reasoning off entirely, and this model refuses it.

The Claude Models API shows why. For Claude Sonnet 5.5 it reports:

| Capability | Value |
| :-- | :-- |
| `thinking.types.disabled.supported` | `false` |
| `thinking.types.between_tools.supported` | `true` |

So Claude Sonnet 5.5 rejects `thinking: {type: "disabled"}`, which turns thinking off, but accepts a different setting that turns off up-front thinking:

```
thinking: {type: "between_tools"}
```

The developer can send that value instead if dropping up-front thinking meets the chatbot's needs. A `"between_tools"` request can still be rejected for a separate reason, such as an effort level the model doesn't allow with that setting.